An internal dashboard at a logistics firm lists the tools attached to each outgoing Claude API request. Its Go author wrote one comparison for pointers, another for strings and a third for wrapped optional values, just to learn which parts were filled in.

One function from the Anthropic Go SDK replaces them. `param.IsOmitted(any)` confirms the presence of any request field tagged `omitzero`, the tag that drops zero values from the JSON. It also works on request unions, which are structs with one `Of`-prefixed field per variant, so it tells which variant is set.

```go
import "github.com/anthropics/anthropic-sdk-go/v2/packages/param"

for _, t := range tools { // []anthropic.ToolUnionParam
	if !param.IsOmitted(t.OfTool) {
		fmt.Println(t.OfTool.Name)
	}
}
```

The check is meant for `omitzero` fields. Required primitives such as `MaxTokens` don't have that tag and are sent even at zero.